**`CMA_SANDBOX_CPUS`**

`CMA_SANDBOX_CPUS` is the setting that fits the Docker Compose stack of self-hosted Claude Managed Agents to a small host. The stack calls for an x86-64 or Arm machine with at least two CPUs. On a smaller machine, set this variable to the host's CPU count when you create the `.env` file. For a host with one CPU, the line is:

```bash
CMA_SANDBOX_CPUS=1
```